Advolve, the AI-native digital marketing company that uses Claude to orchestrate its platform, gave two forecasts for 2025 in Anthropic's case study. It projected 10x revenue for 2025. It also anticipated scaling significantly during that year and managing ad budgets exceeding $100M by year's end. Both numbers were expectations at the time of the case study rather than results already recorded.